**New to this. Where can the productivity plugin pull our wiki or internal docs from?**

That falls under the knowledge base category, which the plugin's files write as the placeholder `~~knowledge base`. The productivity plugin in anthropics/knowledge-work-plugins includes a Notion server for it. If your documentation lives elsewhere, the plugin's CONNECTORS.md names three other options: Confluence, Guru and Coda. Notion is the included server, and the other three are listed alternatives. Since the plugin describes its workflows by category, any MCP server in the knowledge base category works.